Claude Mythos 5.2 has the same base price as Claude Fable 5.2: $8 per million input tokens and $40 per million output tokens. That is below the $10 input and $50 output of Claude Fable 5.1, Fable 5, Mythos 5.1 and Mythos 5. Availability of Mythos 5.2, 5.1 and 5 is limited to organizations verified through Anthropic's verification programs, the Cyber Verification Program being one. To request access, an organization applies to the program that covers its use case.